Team plan organizations lost access to the Claude Science desktop app on December 16, 2026. Team shared that date with the Pro, Max and Ultra plans, and the later date of January 8, 2027 applied to Enterprise plans alone. An admin who managed the standalone app for a Team organization can tell members that Claude Science is now in Claude.